Applications that have not enabled the beta `mid-conversation-system-clear-at-2026-08-21` can still remind Claude on each turn of a Claude API tool loop without harming the prompt cache. The reminder travels in the user message that returns tool output, and previous reminders remain where they were sent:

```json
"content": [
  {"type": "tool_result", ...},
  {"type": "tool_result", ...},
  {"type": "text", "text": "Answer in the user's language."}
]
```

Claude Sonnet 5.5 can ignore reminders repeated after every tool result, whether they use this form or a `clear_at` system message, so neither should be sent that often there. The fallback form is a `text` block following the `tool_result` blocks.